At a community radio station, a volunteer does two dull jobs by hand. She clicks through local venue websites to collect concert dates, then enters the week's shows into a scheduling program installed on the studio computer. The station's developer has a brittle script of recorded clicks and wants Claude to take over.

Claude Platform has a separate tool for each job. The venue websites call for the browser use tool, which lets Claude navigate webpages, read them and interact with them. The browser it works in is one that the developer runs, so the station supplies that browser. The scheduling program is desktop software, which calls for the computer use tool: it controls desktop computer environments through the Messages API.

The deciding question is where the work happens. Webpages point to browser use, and a desktop environment points to computer use.